Best practices for deploying AI agents in an enterprise were among the stated topics of a session led by speakers from Anthropic and Box. Its agenda also promised real-world implementation strategies and lessons learned, along with an account of how AI agents have evolved and what business impact they have had. These topics come from "AI agents in the Enterprise," a webinar that claude.com offers on demand.